A developer of a customer support bot for an online furniture store wants the smallest possible starting context. The plan is to loop over the whole function list and mark every single entry as "load later", including the entry that performs the lookups.

That loop needs an exception. With the tool search tool on the Claude API, available on Claude 4.5 and later models, tools marked `defer_loading: true` load only when Claude discovers them through search. At least one tool must stay non-deferred, and normally that is the tool search tool itself, which should never carry the flag.

Claude's initial context contains only the tool search tool and any non-deferred tools. The developer therefore leaves `tool_search_tool_regex_20251119` without `defer_loading`. A frequently used function such as order status can also stay non-deferred so that it loads immediately, while warranty and assembly functions wait to be found.